**A successful response that does not prove a scan passed**

A job might resend a plugin's current version on every run and treat success as evidence that the version cleared content scanning. For a Claude Enterprise plugin that is already pinned with nothing waiting, that inference fails, because the scan is skipped on such a request. Nothing appears as an event and every field keeps its value. The request still marks the pin as set through the Plugins API, invisibly. This is how `POST /v1/organizations/plugins/{plugin_id}` handles the already-served version.